**Any downside to sending project tags one by one to track down which one the Claude Admin API is rejecting?**

It's the right technique, with one side effect. Errors from the Admin API for project tags (beta, header `ce-project-tags-2026-10-09`) that carry an `error_code`, such as `unknown_tag_key` or `tag_value_not_on_list`, don't say which tag caused them. Sending the tags one at a time reveals the culprit.

These requests aren't dry runs, though. Each request that the API accepts takes effect. If you split three tags into three requests and the second one fails, the first and third are now set on the project while the second is missing. The project can end up with only some of its tags, so fix the rejected tag and send it afterward.